The secret key for the Claude Tag Amplitude connector's API key route is generated in Amplitude by someone with the Manager or Admin role. Create one dedicated to this connector and give it a name that identifies Claude, which lets you rotate or revoke it without affecting the keys your other tools use. Amplitude displays the value only once and cannot show it again, so copy it as soon as it appears. If it is lost, generate a new secret key.